**I'm budgeting for prompt caching on Claude Opus 4.8. Writes and reads seem to be billed differently. What are the actual numbers?**

Prompt caching on Claude Opus 4.8 has three rates, each per million tokens (MTok). A cache write stores prompt content, and a cache read reuses it.

| Operation | Price |
| --- | --- |
| 5-minute cache write | $6.25 / MTok |
| 1-hour cache write | $10 / MTok |
| Cache read | $0.50 / MTok |

Compared with the model's $5 / MTok base input price, both kinds of write cost more, and the 1-hour write is double. A read costs 10% of base input. That ratio is not universal: cache read pricing differs by model, and Claude Opus 5.6, for instance, charges 5% of its own base input price.